**Testing MCP SDK release candidates**

SDK release candidates for the Model Context Protocol (MCP) are something contributors can test as a way to help the project. The reference to test them against is the draft specification, which is kept in `docs/specification/draft/` in the specification repository, whereas the dated folders there hold released versions. Each MCP SDK has its own repository in the `modelcontextprotocol` GitHub organization, and problems with an SDK are reported as issues in that repository.